```text
Claude Code couldn't restart. Your conversation is saved. Start Claude Code again and run /resume to pick it up.
```

Claude Code prints this and exits with status 1 when it was restarting itself, for example to switch to or from fullscreen rendering after `/tui`, and couldn't start the new process. The conversation is on disk. Run `claude` again in your shell, run `/resume`, and select the conversation. If it isn't listed, widen the session picker.